After a month of conversations with teachers, a UX researcher at an education startup has a folder of rough notes from each call and a spreadsheet of questionnaire answers. The planning meeting is close, and she needs the pile organized into findings her team can discuss.

For this job, the Product Management plugin for Claude provides `/synthesize-research`. As the plugin's listing in the claude.com marketplace describes it, the command turns interview notes and survey data into structured insights. Both kinds of material she gathered are named inputs: the call notes are interview notes, and the questionnaire spreadsheet is survey data. Synthesizing user research is one of six parts of the product management workflow that the plugin covers, and `/synthesize-research` is the command assigned to it.